`agent.thinking`, `agent.message` and `agent.thread_context_compacted` each tell a Claude Managed Agents (beta) client something different. `agent.thinking` is a progress signal only: the agent is moving forward through extended thinking, and the event holds none of the thinking content. `agent.message` delivers the content blocks of the agent's response. `agent.thread_context_compacted` reports that conversation history was compacted to fit the context window.